The operations director at a pump manufacturer has a list of nine software systems and wants to know which ones his new AI tooling works with out of the box. For the Claude for Manufacturing plugin the answer is four, once they are connected: Microsoft 365, Oracle NetSuite, Infor M3 and Autodesk Fusion. These are called the supported connectors.

If he opens the plugin's `.mcp.json` configuration file, he will find only one of them there, because Autodesk Fusion is the only connector declared in it. Any other system in the plugin's known-systems registry, the table in `known-systems.md` that lists common plant software, is handled as an engagement for the `custom-connector` skill. That includes Limble CMMS and Onshape, whose vendors publish their own MCP (Model Context Protocol) servers but which are not among the four.